**Q: Whose region and retention settings govern a call that my sandbox makes with a trusted organization's key?**

The trusted organization's. In Claude Managed Agents (beta), a trusted organization is another organization whose API keys and access tokens you have allowed to work in your sandboxes. When sandbox code calls the Claude API with those credentials, the call follows that organization's settings for data retention, encryption and region.

Your agent-level controls don't reach these calls either: the agent's tool settings, approvals and budget don't apply to them. Keep in mind, too, that malicious code in a sandbox can send your data to a trusted organization, so the list should hold only organizations that you trust with everything in your sandboxes.